`CLAUDE_CODE_DISABLE_MOUNTED_DRIVE_RM_PROMPT` turns off Claude Code's mounted drive prompt, the prompt tied to paths such as `/Volumes/USB`, when it is set to `1`. The variable requires Claude Code v2.1.304 or later. Where it is set matters: Claude Code ignores it in the `env` block of a settings file, so it belongs in the environment that launches Claude Code.

```bash
export CLAUDE_CODE_DISABLE_MOUNTED_DRIVE_RM_PROMPT=1
claude
```